**Confirming that a policy reaches the session**

The same task can be requested in many wordings, and a policy written as a Claude Code skill should load for all of them. After putting the skill in place, give Claude the relevant task several times, asking differently on each attempt, and check every time that the skill was loaded. This step is the test that the skill triggers, which is the behavior described in the frontmatter of its `SKILL.md`.